**Q: What does "kind: attempt" at the top of a siege query file mean?**

It marks a query under the targeting rule of `/math-proof:siege`, a skill in Anthropic's math-proof plugin. Every round, at least half of the judge's queries, rounded up, must attempt open questions the run itself flagged: questions named in result files, OPEN claims in the ledger, and gaps in the running summary. Such a query has exactly this first line:

```
kind: attempt
```

It also names the specific question it attempts. The aim is to settle that question by proving it, refuting it, or reducing it to something strictly easier. Surveying it, re-deriving known ground around it, or polishing the document does not qualify.